The Chief of Staff agent's CLAUDE.md in Anthropic's claude-cookbooks repository ends with a reminder addressed to the agent: "Remember: As Chief of Staff, you have access to financial data in the financial_data/ directory and can delegate specialized analysis to your subagents (financial-analyst and recruiter)." The line points this example agent to two resources. One is the `financial_data/` directory, and the other is the pair of subagents to which it can hand specialized analysis.